At semester's end, an online coding school removes hundreds of practice projects in parallel. Its read jobs against Anthropic's Compliance API run fine, but the removals keep returning 429 with a one-second wait.

Two deletes in the new projects experience draw on a separate delete budget for the parent organization, on top of the shared limit of 600 requests per minute:

```text
DELETE /v1/compliance/apps/projects/{project_id}
DELETE /v1/compliance/apps/chats/files/{claude_file_id}
```

The first counts when the project is in the new projects experience, and the second when the file belongs to such a project. A 429 from this budget carries `retry-after: 1`. That second is only a minimum wait, so the school's script should lengthen its pauses exponentially whenever the 429 repeats. All of its parallel workers sit under the same parent organization and share the one delete budget.